While chasing a hook that misbehaves on one machine, a tooling developer wants to see the configuration Claude Code was working from when the hook ran. He set `OTEL_LOG_TOOL_DETAILS=1`, restarted, and still finds no configuration in his logs.

The field he is after is `hook_definitions`, the JSON-serialized hook configuration on Claude Code's OpenTelemetry events `claude_code.hook_execution_start` and `claude_code.hook_execution_complete`. It has two conditions, and both must hold: detailed beta tracing is enabled, and `OTEL_LOG_TOOL_DETAILS=1` is set. With only one of them, Claude Code leaves the attribute out, which explains what he sees. Once he also turns on detailed beta tracing for that machine and keeps the variable set, the start and complete events will include the hook configuration as JSON that he can compare with what he expected.